**`config/mcp-proxy.yaml` and `config/tunnel-client.yaml` for an OAuth route**

`config/mcp-proxy.yaml` and `config/tunnel-client.yaml` both change when a Docker Compose MCP tunnel in Claude Enterprise gains a route to an OAuth authorization server. Make the edits on each host that runs the tunnel stack. These excerpts show only the new entries:

```yaml
# config/mcp-proxy.yaml
routes:
  auth: https://sso.example.corp:8443
```

```yaml
# config/tunnel-client.yaml
servers:
  - name: auth
```

The route opens every path on that internal host and port to Claude and to any process that can reach the proxy. If you can, point it at an address that serves only the OAuth endpoints.